Claude Opus 4.5 is a deprecated model on the Claude API. Anthropic released it on November 24, 2025 and deprecated it on November 23, 2026. Deprecated status means that Claude Opus 4.5 still functions but is no longer recommended for use. Its retirement date is January 22, 2027. Anthropic names Claude Opus 5.6, the current Opus model, as the recommended replacement, and it publishes a migration guide that covers what changes when moving from Claude Opus 4.5 to Claude Opus 5.6.